**Our UI shows "Changes applied" whenever a text editor tool session with Claude finishes. Safe assumption?**

No, that label can be wrong. A session doesn't always include an edit, because Claude may only examine the files with `view` and never request a modification. Your application executes every edit itself, so it can track whether a `str_replace`, `insert` or `create` command actually ran and set the label from that.

What you can expect at the end is an explanation. After examining and possibly editing the files, Claude gives a complete account of what it found and which changes it made. That text is better material for your UI than a fixed success message.